**Surely adding a reviewer model can only help quality. Why would I ever leave it out?**

It doesn't always help. Anthropic's "Building Effective AI Agents" guide lists several cases for avoiding evaluator-optimizer workflows, where one AI system generates content and another critiques it in cycles. Leave the loop out when first-attempt quality already meets requirements, or when the evaluation criteria are subjective or unclear. The same advice holds when time and cost constraints outweigh the quality improvements, and when a deterministic solution exists. The guide also warns against the pattern when the evaluator lacks the domain expertise to give meaningful feedback, or when performance degradation outweighs the benefits.